# Review comments on a proposed Claude Code permissions setup

**The proposal under review**

```text
1. Close the sandbox escape hatch for the team
2. Block certain tools in our custom "docs-writer" agent
3. Answer routine permission prompts with our own logic
4. Keep some paths out of reach with ignorePatterns in project config
5. Show a team message when Claude Code starts
```

**On item 1.** The escape hatch is called dangerouslyDisableSandbox. Claude Code 2.0.30 (October 30, 2025) added the sandbox setting `allowUnsandboxedCommands` so that the hatch could be disabled at policy level. Please name that setting in the proposal.

**On item 2.** The field for this is `disallowedTools`, added to custom agent definitions in 2.0.30 for explicit tool blocking. Version 2.0.43 (November 18, 2025) also gave custom agents a `permissionMode` field and gave subagents a skills frontmatter field for declaring skills to auto-load, so consider both while editing the definition.

**On item 3.** This matches the `PermissionRequest` hook from version 2.0.45 (November 18, 2025), which automatically approves or denies tool permission requests using custom logic.

**On item 4.** Change requested. Version 2.0.35 (November 6, 2025) migrated `ignorePatterns` out of project config and into deny permissions in the localSettings. Rewrite the item in terms of deny permissions.

**On item 5.** The `companyAnnouncements` setting displays announcements on startup and dates from version 2.0.32 (November 4, 2025).

**Overall.** State a minimum version. Item 3 sets it at 2.0.45, the newest of the releases involved.